**Q: Some of our customers in Sequence have aliases as well as their main name. Am I right that Claude can see those if I add the Sequence connector?**

Yes. Looking up customers is one of the key features of the Sequence connector for Claude, and it covers both customers and their aliases. Claude can find a customer in your Sequence billing data and pull account details for context. Three tools in the connector deal with customers: `getCustomer`, `listCustomers` and `listCustomerAliases`. The last of these is the one named for aliases. In practice you ask in plain language, for instance for a customer's aliases and account details, rather than going through Sequence dashboards or exports yourself.